**I've got personal preferences and a few skills in my home directory that I use with Claude Code everywhere. Which setting gets those into an agent built on the Claude Agent SDK?**

The `"user"` source does that. Include it in `settingSources` (TypeScript) or `setting_sources` (Python), the option that selects which file-based settings the Claude Agent SDK loads. From `~/.claude/` it reads your user `settings.json`, your user CLAUDE.md, and the rule files matching `~/.claude/rules/*.md`. It also loads your skills from `~/.claude/skills/`, your commands from `~/.claude/commands/`, and your subagents from `~/.claude/agents/`. If you omit the option entirely, `"user"` is already included, along with `"project"` and `"local"`.